The Session Quality API is Method 1, marked "Recommended", for tracking Zoom Video SDK usage in the Zoom plugin's minutes-calculation guide (anthropics/knowledge-work-plugins). The guide describes it as the "Most accurate method using Zoom's built-in analytics." Method 2 in the same guide is real-time webhook tracking, which follows usage as sessions happen. Both methods arrive at participant-minutes, the sum of each participant's session duration.